An inventory tool that enumerates the credentials in a Claude Managed Agents vault on Claude Platform on AWS calls `GET /v1/vaults/{id}/credentials`. Although this is a listing, the IAM action is `GetVault` rather than `ListVaults`, and the same holds for reading a single credential. If the tool also adds, modifies, archives or deletes credentials with `POST` or `DELETE` under that path, it needs `UpdateVault`, the action that also covers `POST /v1/vaults/{id}`.